Eager to undo a troublesome upgrade, an operator at an online chess academy is about to shut down the new servers first and sort out configuration afterward. On self-hosted Claude Managed Agents, that order can be wrong, because some settings have to be undone while the new release still runs. TLS for the egress gateway is one of them.

The new release's archive holds what the operator needs:

- Its `CHANGELOG.md` lists extra work for going back from each release. That work gets added to the preparation steps that both rollback methods, redeploying the old release and restoring a backup, share.
- Its documentation gives rollback steps for settings. Look up each setting added since the upgrade.

The operator should record every setting that gets undone.